**IP allowlisting: what blocked people see**

Under IP allowlisting (beta), which restricts a Claude organization to trusted IP ranges, a person connecting from a disallowed address lands on a page titled **Your current network can't access this organization**. Admins get no automatic exemption, and neither do owners in a Claude Enterprise organization. To avoid lockout, you can optionally give them a way back in. When they use it from outside the list, the allowlist settings are the only thing they can access.